A developer at a language-learning app company has been asked to change the rules that new Claude workspaces must follow. He has one workspace selected on the Data retention page of the Claude Console, and he is looking through its storage and key settings for the rule that covers everyone.

What he needs is **Policy for new workspaces**, part of Enterprise Frontier Safeguards (EFS, in beta on Claude Platform). The policy is organization-wide, so it is reached from the organization view:

1. Go to the Data retention page at platform.claude.com/data-controls/retention.
2. Select **Organization** at the top of the page.
3. Find **Policy for new workspaces**.

The same place serves for setting the policy the first time and for changing it later. There he can require Anthropic Human Review on or off, require customer-owned storage or a customer-managed key, or name a specific bucket or key.